The build-guide skill in Anthropic's legal-clinic plugin instructs Claude not to prepend `[AI-ASSISTED DRAFT — requires student analysis and attorney review]` to its output. That label is for student outputs, while everything build-guide produces is a supervisor-facing configuration artifact. The guide file it writes is a supervisor configuration document, kept next to CLAUDE.md in the plugin config directory and not in a matter workspace.